Tool use events in Claude Managed Agents report how each tool call was evaluated when the auto permission policy is in use. That policy, which Anthropic announced on September 10, 2026, has the server evaluate every agent or MCP tool call and then run it, deny it, or pause for approval. The tool use events are where that evaluation is reported.